**External Storage ID format on Claude Platform on AWS**

The External Storage ID takes an ARN form through Claude Platform on AWS when the storage's `provider_config.type` is `aws`. In place of an `estrg_` identifier, the ID is the bucket's ARN:

```
arn:<partition>:s3:::<bucket_name>
```

Here `<partition>` is the partition of the bucket's region, and `<bucket_name>` is the name of the bucket. The beta Delete External Storage endpoint uses this value as its `external_storage_id` path parameter for such storage.